Suppose Claude extracts server records from logs, each with a host and a unique ID. A structured outputs schema can mark those strings as `hostname` and `uuid`. Network values can also use `ipv4`, `ipv6`, `uri`, or `email`, and temporal values can use `date`, `time`, `date-time`, or `duration`. These ten are the string formats that structured outputs support, subject to some differing rules on Claude 5.5 and earlier models.

```json
{
  "type": "object",
  "properties": {
    "host": { "type": "string", "format": "hostname" },
    "id": { "type": "string", "format": "uuid" }
  },
  "required": ["host", "id"],
  "additionalProperties": false
}
```